A maintainer trimming a Windows video project finds color-conversion routines in the C# front ends and again in the native bridge underneath. She asks whether the front-end copies need to stay.

The Zoom plugin's Windows Video SDK guide, in Anthropic's knowledge-work-plugins repository, says to remove them. YUV is the video frame format that has to be converted to RGB bitmaps for display, and the C++/CLI wrapper that sits between the C# apps and the native Zoom Video SDK already handles that conversion. The guide's review therefore flags duplicate YUV conversion in two samples. In ZoomVideoSDK.WinForms it is an info-severity finding at lines 369-443. In ZoomVideoSDK.WPF it is a low-severity finding at lines 406-480. The recommendation in both cases is to delete the duplicate code and rely on the wrapper.